**Decision guide: does your Claude agent need a task budget?**

Task budgets are a beta feature of Claude Platform, enabled with the header `task-budgets-2026-03-13`. They give Claude an advisory token total for an agentic loop, the run of thinking, tool calls, tool results and output that answers a user's message. Four questions settle whether to use one.

**Is the workload agentic?** The feature fits best where Claude makes several tool calls and decisions before it finalizes output and waits for a human.

**Which outcome do you want?** Any of these points toward a task budget:

- Claude should regulate its own token spend on a long-horizon task.
- Each task has a predictable cost or latency ceiling.
- Claude should wind down gracefully near the limit, summarizing findings or reporting progress, rather than being cut off mid-action.

**Is the concern depth per step or total work?** How thoroughly Claude reasons about an individual step is a matter for the effort parameter. The amount of work over the entire loop is what a task budget caps. The two are complementary, and both are set in `output_config`.

**Are your platform and model covered?** The beta runs on Microsoft Foundry, Claude Models on Google Cloud (Google managed and Anthropic managed), Claude Platform on AWS and the Claude API. The supported models are `claude-opus-4-7`, `claude-opus-4-8`, `claude-haiku-5-5`, `claude-sonnet-5-5`, `claude-sonnet-5-6`, `claude-opus-5`, `claude-opus-5-5`, `claude-opus-5-6`, `claude-mythos-preview`, `claude-mythos-5`, `claude-fable-5`, `claude-mythos-5-1`, `claude-fable-5-1`, `claude-mythos-5-2` and `claude-fable-5-2`.